A second Compose project is the mechanism that lets a Claude Enterprise MCP tunnel on one Docker Compose host accept a change with no gap. You launch it from the directory that the running install already uses, and the first project is stopped only after the second one is serving. The standard Compose deploy behaves differently: it stops the tunnel client and recreates the containers, so the host accepts no new requests until open calls end and the replacement tunnel client connects. The second-project approach is allowed only when four conditions hold, covering the tunnel client limit, the contents of `docker-compose.yaml`, and the Docker network that the MCP servers use.